**Q: The Claude API came back with `stop_reason` set to `tool_use`, and I'm a bit lost. Where do I find which tool it wants, and what do I build from it?**

The request is in `response.content`. In the Python SDK, go through its blocks and pick out each one where `block.type == "tool_use"`. The tool to run is `block.name` and its arguments are `block.input`. For every such block, build a `tool_result` whose `tool_use_id` is `block.id`:

```python
tool_results = []
for block in response.content:
    if block.type == "tool_use":
        result = run_tool(block.name, block.input)
        tool_results.append(
            {
                "type": "tool_result",
                "tool_use_id": block.id,
                "content": result,
            }
        )
```

Here `run_tool` is a function you write that executes the named tool. The finished `tool_results` list is what you send back to Claude.